**Claude 4.5 as the dividing line for prefills**

Claude 4.5 and earlier models are the ones on which the Messages API accepts a prefill, which is an `assistant` message that the developer writes and places at the end of `messages`. The exception is a model that has been retired on the platform in use, because every request to a retired model fails. Any other model, such as `claude-opus-5-6`, answers a prefill with a 400 error, and an alternative such as structured outputs or a system prompt instruction is needed. The API version plays no part in this rule.